**Which headers to delete, by starting model**

The list of beta headers to delete on the way to Claude Sonnet 5.6 depends on where the code starts. From Claude Sonnet 4.5 or Claude Haiku 4.5, two are unneeded: `context-1m-2025-08-07` and `interleaved-thinking-2025-05-14`. From Claude Sonnet 4, delete those two plus `output-128k-2025-02-19` and `token-efficient-tools-2025-02-19`. Dropping the interleaved thinking header doesn't stop thinking between tool calls, since on Claude Sonnet 5.6 adaptive thinking does that automatically.